**How the steps of a Claude request are recorded and grouped**

Each step in handling a Claude request, such as the Claude SDK sending the request or the Claude API running the model, can be timed and labeled with a name, a kind, a status and key-value attributes. OpenTelemetry calls that single record a span. When several of these records carry the same trace ID, they form a tree, and that tree is called a trace. Claude's SDK and API tracing was a beta feature as of October 13, 2026.